**Value formats of `project_number`, `updated_at` and `expires_at`**

`project_number`, `updated_at` and `expires_at` are all strings in the response of Update Google-Managed Project Data Controls, a beta Claude API endpoint for a Google Cloud project's encryption key and bucket settings. The project number is quoted even though it consists of digits. The other two are timestamps: `updated_at` is a top-level field, while `expires_at` appears in entries of `cmek.retired_keys` and `storage.retired_buckets`.

```json
"project_number": "123456789012",
"updated_at": "2019-12-27T18:11:19.117Z"
```